A developer behind a lab-notebook app tries to install `cma-sandboxes`, the Helm chart that runs one Claude Managed Agents (beta) sandbox per session, with an empty values file. The install fails, because three settings are mandatory in `cma-values.yaml`:

```yaml
platform: eks
egress:
  clusterCIDRs:
    - 203.0.113.10/32
  cmaServer:
    public: true
```

`platform` names the kind of cluster: `gke`, `eks`, or `generic` for anything else. `egress.clusterCIDRs` lists addresses of yours that sandboxes must never reach. Private ranges are blocked by the chart already, so the list holds the others, such as the cluster's Kubernetes API endpoint, which `203.0.113.10/32` stands for here. `egress.cmaServer.public` is `true` because the Claude API's address is public.

In certain cases, `egress.clusterIsPrivate: true` is used in place of `egress.clusterCIDRs`. The chart's install guide on GitHub says when.